**Hi! Our app has thousands of end users behind one backend, and I'd love to filter Claude API spans by person. What's the trick in Python?**

Send a `user.id` entry in OpenTelemetry baggage, the key-value pairs in the W3C `baggage` header. The Claude API sets `user.id` on that request's API spans:

```python
from anthropic import Anthropic
from opentelemetry import baggage, context

client = Anthropic()

token = context.attach(baggage.set_baggage("user.id", "4f2a"))
try:
    message = client.messages.create(
        model="claude-opus-5-6",
        max_tokens=1024,
        messages=[{"role": "user", "content": "Suggest a name for my bakery"}],
    )
finally:
    context.detach(token)
```

Register the W3C baggage propagator so the entry is sent. Pick an opaque ID like `4f2a`: the API protects user privacy by discarding any `user.id` that contains an email address. Organizations with a HIPAA or FERPA data-handling restriction with Anthropic get no `user.id` at all.